**Filter by status**

**Filter by status** narrows the sessions list that the Claude Code VS Code extension shows from the Activity Bar. Click the funnel icon at the top of the list, then check the states you want to see, such as **Needs input**, **Working**, or **Completed**. Filtering requires Claude Code v2.1.271 or later. While any filter is on, archived sessions don't appear, so turn filters off before looking for one.